**Q: I never configured `autoModeEnabled`, so I assumed Auto mode was off in Claude Desktop on 3P. Why are Code sessions starting in it?**

An unset key doesn't mean off. Auto mode, where a safety classifier reviews Claude's actions and blocks risky ones, responds to `autoModeEnabled` in three ways:

- **Not set:** Code sessions offer Auto mode, and new sessions start in it unless the user has already chosen another mode or a Claude Code `permissions.defaultMode` applies.
- **`true`:** Auto mode is also offered in tasks in the Claude tab.
- **`false`:** Auto mode is removed from both tabs.

To switch it off everywhere, set the key to `false`. To extend it to tasks, set it to `true`. The mode also needs a model that supports it.